An animation studio's security lead wants to approve exactly the permissions a new job needs and asks the developer for a list. The job runs once a day, comparing logged sign-offs on security controls with current results.

It reads two Compliance API sources and needs a Compliance Access Key that covers the organization. The scopes are:

| Source | Scope |
| --- | --- |
| Security posture endpoint | `read:compliance_org_data` |
| Activity Feed | `read:compliance_activities` |
| Both sources | `read:org_audit` |

The developer can request the two specific scopes together, or ask for `read:org_audit` alone, which serves for both. Holding only one of the specific scopes covers only one source. Whichever option the lead approves, the key must also cover the organization being checked, and the Compliance API must be enabled.